After a QA engineer turns on request inspection for his sandboxed test suite, he expects certificate errors, since the proxy now presents its own certificates for HTTPS sites. Anthropic Sandbox Runtime (srt) handles this when the experimental `network.tlsTerminate` setting is on. It points the sandboxed process at a trust bundle with two parts. The first is the MITM CA, the certificate authority that signs the certificates srt's proxy mints. It comes from `caCertPath` and `caKeyPath`, or srt uses an ephemeral CA if those are omitted. The second is the host's regular root certificates. Because both are present, proxy-minted certificates and real upstream certificates both verify inside the sandbox, and he does not have to supply a CA of his own to get started.